Receiving `access_denied` after Linked billing approval (Claude API, beta) doesn't identify a single cause. It can mean that the person clicked **Cancel**, so no connection was made, and the browser came back to the app. It can also mean that the person lacked the Admin or Billing role in every organization eligible to link, was offered no organization, and went back to the app. The error has further causes beyond these two.